**Questions to check when considering MCP Memory**

A person looking at Mnemoverse's MCP Memory plugin in the Claude marketplace can test it against a few practical questions, using what its listing states.

**Will the same memory setup reach more than one product?**
Mnemoverse says that one key works across Claude Code, Cursor, VS Code and ChatGPT. Someone who uses two or more of those four would, by the developer's account, use the same key in each.

**Is there anything to operate?**
The developer calls the memory "hosted" and says there is "no infra to run", meaning no infrastructure for the user to run.

**Does every fact keep the same standing?**
Not as Mnemoverse describes it. The company presents MCP Memory as persistent memory for AI agents that "learns which facts help and lets the rest fade".

**Are there tools for deletion?**
Yes, there are two: `memory_delete` and `memory_delete_domain`.

**Which tools deal with rooms?**
Four tool names refer to rooms: `memory_create_room`, `memory_invite_to_room`, `memory_join_room` and `memory_list_rooms`.

**What else is in the tool set?**
MCP Memory has 12 tools in total. Beyond the six deletion and room tools already named, the plugin provides `memory_write`, `memory_read`, `memory_list_recent`, `memory_feedback`, `memory_stats` and `vault_list`.

The answers about the shared key, hosting and the fading of unhelpful facts rest on Mnemoverse's own description of the plugin. The tool names come from the tool list on the plugin's marketplace page at claude.com.